To find out which Model Context Protocol (MCP) version a connection ended up using, a Python client asks the connected `Client` object. Client and server agree on a version while connecting, and the MCP Python SDK (2.4.0 or higher) exposes the outcome afterwards as `protocol_version`. The chatbot in the Python "Build an MCP client" tutorial uses it for a startup message that shows the agreed version and lists the server's tool names.

```python
version = self.client.protocol_version
response = await self.client.list_tools()
print(version, [tool.name for tool in response.tools])
```

In this snippet, `self.client` is the already connected `Client`.